An operations engineer, Mei, runs an overnight job in which an agent reviews hundreds of supplier records. She wonders whether summarizing the conversation once is enough, since the history will fill up again afterward.

It does fill up again, and SDK-based compaction can fire more than once in a single run of the Anthropic Python SDK's beta tool runner (0.74.1 or later). In the November 24, 2025 Claude Cookbook tutorial, input grew from 1,774 tokens on turn 17 to 4,914 tokens on turn 24, and a second compaction followed. A drop in message count marks each event:

```python
runner = client.beta.messages.tool_runner(
    model=MODEL, max_tokens=4096, tools=tools, messages=messages,
    compaction_control={"enabled": True, "context_token_threshold": 5000},
)
compaction_count = 0
prev_msg_count = 0
for message in runner:
    curr_msg_count = len(list(runner._params["messages"]))
    if curr_msg_count < prev_msg_count:
        compaction_count += 1
    prev_msg_count = curr_msg_count
```

Server-side compaction is recommended instead for Opus 4.6.